**Choosing how to run Claude's pull request review**

A team that needs control of its review pipeline, or wants API calls to go through its own cloud agreement on AWS Bedrock, Google Vertex or Microsoft Foundry, should run Claude's pull request review inside its own CI, and the tool for that is the claude-code-action. When getting started quickly matters most, an admin can switch on the managed option and pick the repositories it covers; that option is the Code Review service. Both routes appear in Anthropic's AI-native SDLC playbook, dated August 21, 2026.